Kenji logs in to a headless Linux build box over SSH, starts his server-testing tool, and sees a warning scroll past in the terminal. Later he finds his tokens sitting readable in a file under his home directory, although he never asked for that.

This is the automatic fallback of the MCP Inspector (v2). When the OS keychain cannot be reached, the Inspector stores secrets in `~/.mcp-inspector/secrets.json` without being asked, and that file is unencrypted unless a key is supplied. The fallback happens on Linux without libsecret or a running Secret Service, on a headless server or in an SSH session with no D-Bus session, and on Android/Termux.

Only two signs reveal it: a warning on stderr when the store is selected, and a footer in the web client's settings dialogs. On such hosts, Kenji should look for either one before entering credentials.